At a company whose microservices have long passed trace context in the B3 format, an architect sees the SDK's Claude request spans nested correctly, but Anthropic's server-side spans don't attach beneath them. The likely cause is the propagator, the OpenTelemetry component that serializes trace context into headers. The `anthropic` SDK writes trace context through the application's global propagator. The Claude API needs the W3C `traceparent` header to find the SDK's span, and it can't read a different format such as B3.

The fix is to add the W3C trace-context propagator as well, alongside the B3 one that the other services rely on. The API can then parent its SERVER span under the SDK's CLIENT span. This tracing is in beta, and the server-side spans are available on the Claude API only.